**Q: Oldest package versions I can get away with for the Bio-Research plugin's scvi-tools skill?**

The plugin's scvi-tools environment reference, `environment_setup.md`, lists six minimums. scvi-tools 1.0.0 is required for the current API. scanpy 1.9.0 brings HVG (highly variable gene) selection improvements, anndata 0.9.0 has improved MuData support, and torch 2.0.0 has performance improvements. Two more are tied to particular models: mudata 0.2.0 is required for MultiVI, and scvelo 0.2.5 is required for veloVI. The reference also advises pinning versions for reproducibility, and shows it like this:

```bash
pip install \
    scvi-tools>=1.0.0 \
    scanpy>=1.9.0 \
    anndata>=0.9.0 \
    torch>=2.0.0
```